**Re-drawing the split**

Re-drawing the split means assigning eval cases to train and test again before hill-climbing a Claude-powered app begins. Train is the slice whose transcripts get analyzed, and test is the held-out slice that supplies the headline score. The trigger comes from the baseline, the run of the unmodified app: if the train mean and the test mean fail to agree within noise, a new split is drawn. This happens before round 1, since the split is fixed once iteration starts.